**Q: I run estimating at a job shop and we're trying out Claude for Manufacturing. My understanding is that when the inquiry intake skill says no-bid, the RFQ is effectively declined. Is that how it works?**

No. The `customer-inquiry-intake` skill in Anthropic's Claude for Manufacturing plugin tells Claude never to assert a no-bid as a decision. A `no_bid` result is a recommendation, and the decision stays with the estimator. The skill's bid/no-bid reference explains the limit: "It knows what is in the data, and the data is not all of it." The skill does not know about your relationship with this customer, the strategic reason to take a marginal job, or the conversation somebody had at a trade show last month. Any of those could make a job worth quoting even when the data points toward declining it.